A freelance developer has been hired to connect a client's internal tools to documents kept in Zoom, and she wants one list of every call she can make before she writes any code. The Zoom plugin, a Claude plugin for planning, building and debugging Zoom integrations, has such a list. It lives in Anthropic's knowledge-work-plugins repository on GitHub under `partner-built/zoom-plugin`, and its rest-api skill includes a reference file named `zoom-docs.md`:

```
partner-built/zoom-plugin/skills/rest-api/references/zoom-docs.md
```

The file is an endpoint inventory for the Zoom Docs API. It mirrors the official Zoom API Hub OpenAPI document for that product area, which is published at https://developers.zoom.us/api-hub/zoom-docs/methods/endpoints.json. She can read the methods, paths, summaries and operation IDs in the reference file and trace any of them back to that OpenAPI JSON.